Two rounds of testing and fixing have gone into a restaurant owner's proposal for a second location. He could keep repeating the cycle indefinitely and needs a way to tell when to stop.

Anthropic's doc-coauthoring skill, published in the anthropics/skills GitHub repository, defines an exit condition for Reader Testing, the stage in which a fresh Claude instance called Reader Claude answers likely reader questions about the document. The doc is ready when Reader Claude consistently answers questions correctly and does not surface new gaps or ambiguities. Both parts have to hold, so correct answers accompanied by a newly flagged ambiguity do not yet meet it. The condition is the same for both approaches: testing that Claude runs through sub-agents, as in Claude Code, and testing that the user runs manually, as in the claude.ai web interface.